**`rbac_group_ids[]` in the Claude Enterprise cost report**

`rbac_group_ids[]` filters `GET /v1/organizations/analytics/cost_report`, the legacy Claude API cost report (Claude Enterprise plan, `read:analytics` scope), to usage attributed to specific RBAC groups. Two ID forms work: tagged RBAC group IDs (`rbac_group_...`) and bare group UUIDs. A row matches when its user belonged to any of the listed groups on the UTC day the usage occurred. Usage with no group attribution never matches.

```
GET /v1/organizations/analytics/cost_report?starting_at=2026-03-01T00:00:00Z&rbac_group_ids[]=rbac_group_...
```